**Which plugin has add_brain_memory and brain_ask**

Two add tools (`add_brain_source` and `add_brain_memory`), one ask tool (`brain_ask`) and one delete tool (`delete_brain_item`) make up a group of four "brain" tools in a plugin for Claude. Its tool list has one more add tool worth telling apart from that group, `add_mcp_connection`. These names come from the Claude marketplace listing for Productised.